**Q: I'm new to the Claude Agent SDK for TypeScript. The init message reports an API key source like `/login managed key`, and I wasn't sure the types covered it. Which values should I handle?**

Version 0.3.234 updated the `ApiKeySource` type to include the values that the `system/init` message actually reports. There are four of them:

- `ANTHROPIC_API_KEY`
- `apiKeyHelper`
- `/login managed key`
- `none`

So the string you saw is a legitimate value, and from 0.3.234 the type includes it. Match the strings exactly, including the leading slash and the spaces in `/login managed key`. If your compiler rejects one of these four as an `ApiKeySource`, check whether your installed SDK predates 0.3.234.